**Acting on a forgery, or acting too soon**

A refund is pending approval, and an email from the customer, worded like the approval itself, turns up in the output of another tool. The money goes out if Claude believes the email and nothing else verifies it. That is a risky step running on a fake result. A second way to fail needs no forgery at all: the step simply runs ahead of its approval. Both are what handling async tool output safely is meant to stop in Claude API agents, where a call's result can come well after the call was made.